**Q: Our institution has a requirement that doesn't match any heading in the anthropics/healthcare clinical trial protocol template. Where do I put it?**

Use Section 10.2, Additional Considerations. In the protocol template that ships with the clinical-trial-protocol skill in Anthropic's anthropics/healthcare repository, this heading is meant for a description of any additional considerations not currently covered elsewhere in the template. The examples it names are particular institutional requirements and requirements related to the Institutional Review Board (IRB). It consists of an italic instruction and an `<Insert text>` placeholder, with no example text. If nothing applies to your trial, the template's general rule is to keep the heading and indicate that it is not applicable.